**Two flags compared: `--redo` and `--check-integrations`**

The cold-start-interview skill belongs to the ai-governance-legal plugin in Anthropic's claude-for-legal GitHub repository. It interviews an AI governance team and, drawing on the team's AI policy, a reference impact assessment and key vendor AI agreements, writes a practice profile to `~/.claude/plugins/config/claude-for-legal/ai-governance-legal/CLAUDE.md`. Two flags let a user revisit that profile, and they differ in how much of it they touch.

| | `--redo` | `--check-integrations` |
|---|---|---|
| Runs the full interview | Yes | No |
| What changes | The whole practice profile is overwritten | The `## Available integrations` table is refreshed |
| Main action | Asks the interview again | Re-scans available MCP connectors |

With `--redo`, an already configured team starts over. The flag matters because a populated profile otherwise counts as configured and is not overwritten without confirmation.

The narrower option suits the moment after a new connector has been set up, such as Slack, document storage or scheduled-tasks:

```
/ai-governance-legal:cold-start-interview --check-integrations
```

A strict rule governs how connectors are reported during probing. Claude is to show ✓ only when an MCP tool call actually succeeded. A connector that is configured but has not been tested gets ⚪, along with a one-line how-to for confirming it. The skill forbids granting ✓ on the strength of `.mcp.json` declarations alone, on the grounds that doing so "misleads users into thinking something is wired up when it isn't."